**Can I pair messages up by index, even for user and odd for assistant?**

*That's how I've always walked chat histories, so I did it in my hook server too.*

Index pairing will mislabel turns. Inference hooks (a Claude Enterprise feature) leave some content out of the transcript they send your AI security server, such as Claude's hidden reasoning. When every block in a turn is excluded, the whole turn is omitted from `messages`. The array therefore isn't guaranteed to alternate strictly between user and assistant. Read each entry's `role` field, which is `user` or `assistant`, and don't derive it from position or reject a request over its ordering.